**Worked example: repairing a rejected TRES Finance transaction CSV**

Suppose a CSV prepared for the TRES Finance bulk transaction upload starts with this header row:

```
year,month,day,time,wallet_address,third_party,network,direction,type,asset_identifier,amount,fiat_value,fiat_currency,hash,transfer_id,function_name,method_id
```

These are programmatic names in snake_case, lowercase words joined by underscores. The tres-upload-tx-header-validation skill, part of the TRES Finance plugin for Claude Code, identifies exactly this row as the common mistake it exists to prevent, and states that TRES rejects it. The reason, per the skill, is that TRES compares the header row with human-readable display names that have spaces and title case, so wrong names produce this failure:

```
Missing required column(s): Year, Month, Day, Time, Organizational Wallet, Participating Wallet, Network, Direction, Financial Action, Asset Identifier, Amount, Fiat Currency, Transaction Hash, Transfer ID, Function Name, Method ID
```

Some of the repairs amount to capitalizing and replacing underscores with spaces, as when `fiat_currency` becomes `Fiat Currency`. Four of them change the wording itself, and the skill calls these out by name:

- `wallet_address` is replaced by `Organizational Wallet`
- `third_party` is replaced by `Participating Wallet`
- `type` is replaced by `Financial Action`
- `hash` is replaced by `Transaction Hash`

After the repair, the first line of the file should read exactly as the skill prescribes:

```
Year,Month,Day,Time,Organizational Wallet,Participating Wallet,Network,Direction,Financial Action,Asset Identifier,Amount,Fiat Value,Fiat Currency,Transaction Hash,Transfer ID,Function Name,Method ID
```